**Q: Matter workspaces in `ai-governance-legal` are for every user, in-house teams included, right?**

No. The AI Governance Plugin in Anthropic's claude-for-legal repository marks this command as being for multi-client private practice only:

```
/ai-governance-legal:matter-workspace
```

It manages matter workspaces and has five options: new, list, switch, close and none. With the skill, a practice serving several clients can create, list, switch between and close workspaces. Its purpose is isolation: each client or matter is kept separate so that context does not leak across them. A lawyer in private practice handling AI governance work for several clients is the intended user, while an in-house team falls outside the command's stated scope.